**At what moment may the client's own tool begin?**

There are only two valid moments to begin executing a custom tool in a Claude Managed Agents session with async tools. One comes immediately, when the call arrives already permitted. The other comes later, after the client has approved a call that needed approval and the server has echoed that confirmation. A refused call has no such moment and is never executed. Which case applies is read from `evaluated_permission` on the `agent.custom_tool_use` event: `allow` for the immediate start, `ask` for the start after the echo, `deny` for no run.